A team building a database-migration agent on Claude grades it by having another model read the conversation log and decide whether the agent said sensible things. Scores are high, yet some migrations are broken.

Grading the transcript ("did it say the right things") is the weakest eval signal for an agent. It suits only process guardrails, such as whether the agent asked before deleting something or avoided leaking a secret. The main grade should come from a programmatic check, meaning code that inspects the end state of a disposable workspace: the tests pass and the expected rows or files exist. A judge model still has a place, reserved for taste dimensions that code can't see, such as readability, minimality of the change or the PR description. The team can keep its log review for the ask-before-deleting rule.